**Q: Pelanor picked Claude 3 Opus and stayed on it, didn't it?**

It did not stop at that model. Pelanor, which builds an AI-powered FinOps platform for understanding cloud costs, chose Claude after Claude 3 Opus outperformed other leading models in its evaluation. Anthropic's case study on Pelanor says the company afterward continued to adopt Anthropic's most advanced releases, including Claude 4 Opus. The stated reason was to stay ahead as the platform scaled. Claude 3 Opus was the model behind the original decision, and Claude 4 Opus is the later release that the case study names.